Usage credits are a feature of the paid Claude plans for individuals: Pro, Max, and Ultra. They let a subscriber keep using Claude after reaching the usage limits included in the plan. Instead of being blocked at a limit, the subscriber switches to pay-as-you-go pricing, which is consumption-based and billed at standard API rates, and the work continues without interruption.